**Two sign-in problems in VS Code**

Amara develops inside VS Code windows connected to a remote server over SSH. Two things bothered her about the Claude Code extension. She wanted to sign in with her Console account without an API key being created, and she had trouble finishing the sign-in to an MCP server from the remote window.

Claude Code 2.1.325 (November 13, 2026) added something to the VS Code extension for each. The first addition was a Console sign-in that creates no API key, which Amara can choose when she signs in. The second was a field for pasting the redirect URL when signing in to an MCP server from the panel in SSH, WSL and container windows. Amara copies the redirect URL from the MCP sign-in and pastes it into that field.